At a news publisher, all AI traffic passes through one internal routing service, and the new fact-checking agent will use it too. The developer documenting the system can't work out whose retention terms to write down, since the agent server only ever talks to that service.

In self-hosted Claude Managed Agents this arrangement is a model gateway, and the terms depend on the provider that the gateway sends the calls to. If it forwards to the Claude API, the organization's data retention agreement and settings with Anthropic apply. If it forwards to Amazon Bedrock, the agreement with that cloud provider applies. For a provider beyond those two, Microsoft Foundry, and Claude Models on Google Cloud (Google managed), Anthropic's API and data retention guide names each platform's data processor.

She should also check the model: some have their own data retention requirement, which applies wherever they're offered.